A developer supporting a finance team tries to move a wallet's sync start to New Year's Day and supplies the date as `2025-01-01`, with no time or zone. The TRES Finance API answers with a DateTime parse error.

According to the tres-settings-management skill in the TRES Finance plugin for Claude Code, that error from the TRES MCP GraphQL API means the format is wrong. DateTime values must be ISO 8601 with timezone, such as `"2025-01-01T00:00:00+00:00"`, where the closing `+00:00` supplies the timezone. A correctly formatted call looks like this:

```graphql
mutation {
  setPlatformSettings(
    platform: ARBITRUM
    internalAccountId: 714128
    minLastSyncedAt: "2025-01-01T00:00:00+00:00"
  ) {
    settingsId
    platformSettings { minLastSyncedAt }
  }
}
```

As with every mutation under the skill, Claude shows the current and new values and gets approval before running it.